**Q: I'm new to MCP and I typed my API key straight into the client's config file. It's on my own computer, so is that a problem?**

For a long-lived secret, yes. Model Context Protocol (MCP) client configuration files sit at a known, predictable location on disk, so long-lived secrets should stay out of them in plaintext. The preferred place is your operating system's secret store: macOS Keychain, Windows Credential Manager, or the freedesktop Secret Service on Linux. That option depends on your client, because it works only where the client supports referencing the store, so check what yours offers. In any case, give each server its own narrowly scoped token to keep a leak contained and revocable.